`id` identifies a security control in the Security posture results of Claude Platform's Compliance API. It never changes and is identical for all organizations; `sso_enabled`, `directory_sync_enabled`, `allowed_invite_domains` and `oauth_conditional_access` are examples. Its neighbor `display_name` has no such guarantee, being English display text that may be reworded:

```json
"id": "sso_enabled",
"display_name": "Single sign-on (SSO)"
```